**Is concatenating the summary text enough to save Claude's turn?**

*Q: I stream thinking summaries with the Python SDK and append every `delta.thinking` string to a buffer. I figured that buffer plus the answer text is the assistant message for my chat history. Right?*

That buffer is fine for display, but it misses a piece. A thinking block on the Claude API also has a signature, and the signature streams last, after the summary text. A message assembled by hand from `thinking_delta` and `text_delta` content alone won't contain it. When the conversation is going to continue, have the SDK's helper build the final message, because that approach keeps the signature.